Get User Profile, the Claude API endpoint at `GET /v1/user_profiles/{user_profile_id}`, accepts two headers, `anthropic-version` and `anthropic-workspace-id`. Both are strings and both are optional. The endpoint returns a `UserProfile` object, the record of an entity that a platform serves through the API. This request sends the first of the two optional headers along with a bearer token:

```bash
curl https://api.anthropic.com/v1/user_profiles/$USER_PROFILE_ID \
    -H 'anthropic-version: 2026-10-21' \
    -H "Authorization: Bearer $ANTHROPIC_API_KEY"
```